**Member keys in the computer toolset's `configs`**

The `configs` object of the `computer_toolset_20260801` computer toolset, in the Claude API's beta Messages API, accepts 17 member keys: `type`, `cursor_position`, `double_click`, `hold_key`, `key`, `left_click`, `left_click_drag`, `left_mouse_down`, `left_mouse_up`, `middle_click`, `mouse_move`, `right_click`, `screenshot`, `scroll`, `triple_click`, `wait` and `zoom`. Each key is optional and holds that member's config overrides or null. The `type` key inside `configs` is a member name, separate from the entry's own `type`.

```json
{
  "type": "computer_toolset_20260801",
  "configs": { "zoom": { "enabled": false }, "wait": null }
}
```